**Can I send just the tool result, without the earlier messages?**

Claude already saw the question and asked for the tool, so resending everything feels redundant.

You need to resend it. The follow-up request that returns a tool result to the Claude API must include the complete conversation history plus the new tool result block. The history covers the user's question and Claude's tool use block, which is the block that requested the call. Take a user who asks "What's the current time?" The follow-up request carries that question, Claude's tool use block asking for the time function, and your tool result block with the output, such as "12:47:13". Send the tool schema in the same request as well.